Lena writes command-line utilities for embedded engineers and releases all of them as crates. Her newest project is a Model Context Protocol (MCP) server for reading firmware logs, and she would like to release it the same way instead of learning a new packaging routine.

The Cargo package type in the MCP Registry (currently in preview) fits. With `"registryType": "cargo"` in `server.json`, the file describing her server, it is distributed as source via crates.io, the only Cargo registry currently supported. This route is idiomatic for the Rust ecosystem and consistent with how Rust CLIs are typically published.

The cost falls on end users: each of them needs the Rust toolchain (`rustup`) to run `cargo install`. Lena's audience already works in Rust, so the requirement suits them. An author whose priority is avoiding that toolchain would choose MCPB, the prebuilt-binary path, instead.